Laravel Boost showed 21,924 installs on its listing in the Claude marketplace. The plugin is a Laravel development toolkit that runs as an MCP server via `php artisan boost:mcp`, and the listing describes it as providing intelligent assistance for Laravel applications. The install figure appeared on that page alongside an install option and a link to view the plugin's source.